A test's pass-or-fail result has a fixed shape, while a remark about how the session went does not. That difference decides how a long-running Claude agent should store each one. General progress and context can be written as unstructured, freeform notes, such as `- Fixed authentication token validation`. Test results and task status call for a format in which Claude can see the schema requirements explicitly, which points to JSON or a similar structured format:

```json
{ "id": 2, "name": "user_management", "status": "failing" }
```